**Archive** is the command that removes a Cowork project from your list. Open the project's menu in the sidebar and choose it. Archiving also deletes the project's metadata: its name, instructions, links, and memory. The exception is Claude Desktop deployed by an organization with its own model provider, where that metadata is kept. The local folders you attached are left alone, and your files remain exactly where they are on disk.